A founder can believe they are doing due diligence while actually assembling an elaborate, well-researched-looking argument for a bad idea. Anthropic explains that AI tools go where they are directed, so they will supply evidence in favor of an idea or a figure that makes the total addressable market (TAM) appear fundable. Its Founder's Playbook for AI-native startups describes this as confirmation bias equipped with "a research engine" and lists the Idea stage risk under the name loss of objectivity.